# Symptom lookup: empty values after moving Admin API code to `2026-10-21`

An internal dashboard built on the Claude Admin API shows blanks after an upgrade to an SDK release that sends API version `2026-10-21`. Requests succeed, because the API removes the old fields from responses without reporting an error. Match the symptom to its fix.

**The user column in a Claude Enterprise Analytics per-user usage or cost report is empty.** The code reads `actor.email`. Switch it to `actor.email_address`.

**Claude Enterprise Analytics activity summaries appear to have no entries.** Look under `data`, which took over from `summaries`.

**RBAC (role-based access control) groups seem to have no roles.** Create, list, retrieve and update responses now carry `role_ids`, and `roles` is gone.

**RBAC group members can't be joined to their groups.** The join field from list, add and remove is `rbac_group_id`, formerly `group_id`.

**RBAC role labels are blank.** List and retrieve return `display_name` instead of `name`.

**Every API key looks as if it has no workspace.** List, retrieve and update responses replaced `workspace_id` with `scope`, and a plain rename won't do. Under `2023-06-01`, `null` covered two cases: a key in the Default Workspace and an all-workspaces key. Under `2026-10-21` they are distinct. A workspace key, including one in the Default Workspace, has its workspace's actual ID in `scope.workspace_id`. An all-workspaces key contains no `workspace_id` and looks like this:

```json
{"scope": {"type": "organization"}}
```

Review each branch that treated `null` as meaningful and decide which of the two cases it intended. Leave the `workspace_id` filter on the API key list as it is, since that request parameter did not change.